An architecture firm reorganizes its project teams often, and a developer has written a job that mirrors those teams into the firm's Claude Enterprise (claude.ai) organization. His Enterprise Admin API key was created for an earlier onboarding script and carries only `read:members` and `write:members`. He wonders whether it is enough for team work.

It is not, because groups have scopes of their own in the Admin API. A scope is the named permission a key needs for a given request. Group `GET` endpoints, such as `GET /v1/organizations/rbac_groups`, need `read:rbac_groups`. Group `POST` and `DELETE` endpoints, such as creating a group or calling `DELETE /v1/organizations/rbac_groups/{rbac_group_id}`, need `write:rbac_groups`.

Since the job first reads existing groups and then creates, renames or deletes them, he gives its key both group scopes. A report that only lists groups could use `read:rbac_groups` alone.